**Q: My hook has `if` set to `Bash(git push *)` so it catches pushes, but it never fires in the Claude tab of Claude Desktop on 3P. What am I missing?**

In the Claude tab, a hook whose `if` names a shell command, such as `Bash(git push *)`, doesn't run. Move the filtering out of the hook's configuration and into its script:

- Leave out `if`.
- Keep `Bash` as the matcher.
- Have the script check `tool_input.command` and decide whether the command is a `git push`.

One detail matters if your script also looks at which tool was called: the tool name it sees is `mcp__workspace__bash`, even though the matcher stays `Bash`.